**If I never set effort on Claude Opus 4.8, what level am I getting? And while I'm here, what are its cutoff dates?**

You get `high`, which is the default of the effort parameter for Claude Opus 4.8 on the Claude API. The model uses adaptive thinking, where it decides how much to think and effort steers that decision. Defaults differ between models: Claude Opus 5.6, for example, defaults to `medium`.

Both cutoffs for Claude Opus 4.8 are January 2026. One is the training data cutoff. The other is the reliable knowledge cutoff, the date through which the model's knowledge is most extensive and reliable.